At a university IT help desk, an internal tool opens an agent conversation first and connects a GitHub repository only after the technician says which campus system is broken. Each repository carries its own troubleshooting playbooks, but the agent never announces or uses them.

The order of those steps is the cause. In Claude Managed Agents, playbooks stored as skills (`.claude/skills/<skill-name>/SKILL.md` at the repository root) are discovered by one scan at session start. A repository added to a session that is already running is not scanned, so its `.claude/skills` content isn't loaded as skills.

The tool should ask which system is involved before it creates the session, then mount that repository as a `github_repository` resource from the start. If the need for another repository's skills appears midway, the tool starts a new session that mounts it. Only cloud sandboxes support this resource.